**Telling whether a memory version was redacted on the Claude API**

Success of a retrieval says nothing about redaction, because the Claude API returns a memory version successfully even after it has been redacted. A memory version is a single recorded change to a memory in a memory store, which is a beta feature, and it arrives as a `BetaManagedAgentsMemoryVersion` object. To find out whether redaction has happened, look at one field of that object: `redacted_at`.